An engineer inherits a Google Kubernetes Engine (GKE) Standard cluster for a museum's cataloging agent, with no notes on how name resolution was configured. She needs that answer to fill in the `gke` setting of `cma-sandboxes`, Anthropic's Helm chart for Claude Managed Agents (beta) sandboxes.

She starts in the Google Cloud console, where the **DNS provider** field on the cluster's page shows the provider. If it's kube-dns, she checks for NodeLocal DNSCache:

```bash
kubectl -n kube-system get pods
```

Pods named `node-local-dns` in the output mean that the cache is running. The setting is then `gke: {dns: nodeLocalCache, kubeDnsUpstreamIP: <address>}`, and this command prints the address:

```bash
kubectl -n kube-system get svc kube-dns-upstream -o jsonpath='{.spec.clusterIP}'
```

With kube-dns and no such pods, no `gke` setting is necessary. Cloud DNS takes `gke: {dns: cloudDns}`.